`client.organization.federation.issuers.list` and `client.organization.federation.issuers.archive` are Anthropic Python SDK methods for Workload Identity Federation issuers, the resources that register OIDC identity providers with an organization. The first lists issuers and accepts `limit`. The second takes an `fdis_` ID and returns the issuer with `archived_at`. Both call the Admin API and need an `org:admin` token.

```python
client = anthropic.Anthropic()

for issuer in client.organization.federation.issuers.list(limit=20):
    print(f"{issuer.id}: {issuer.name}")

archived = client.organization.federation.issuers.archive(
    "fdis_01ABCDEFabcdef0123456789XY"
)
print(f"archived_at: {archived.archived_at}")
```